# Troubleshooting: Claude Code browser sign-in fails behind a proxy

Signing in to Claude Code involves several hosts, and the symptom often identifies the one your proxy blocks.

**"Couldn't finish loading"**
The claude.ai page where you authorize Claude Code loads its scripts from `assets-proxy.anthropic.com`. Allow that host. A claude.ai account sign-in also needs `claude.ai` for authentication and `claude.com`, because the browser opens a `claude.com` page that redirects to `claude.ai`. The CLI reaches `claude.com` for pre-approved WebFetch documentation lookups too.

**"couldn't verify your browser"**
An hCaptcha check runs in the browser you sign in with, for both claude.ai and Anthropic Console accounts. Allow `hcaptcha.com` and `*.hcaptcha.com`. For claude.ai accounts the same check uses `captcha.claudeusercontent.com`, and blocking it can also make sign-in fail.

**"Incompatible browser extension or network configuration"**
claude.ai can show a Cloudflare browser check before a page loads, including during sign-in. The check can't finish while `challenges.cloudflare.com` is blocked.

**Single sign-on (SSO) users can't get through**
Check `sso.claude.com`, part of the browser flow for SSO organizations, and `api.workos.com`, used in the sign-in browser. Then open your identity provider's SSO settings for Claude: if the redirect URI or Assertion Consumer Service (ACS) URL is on `auth.workos.com`, allow that host. Administrators who set up or manage SSO or SCIM provisioning from claude.ai's organization settings need `setup.workos.com`.

**`platform.claude.com` was left off because nobody uses Console**
Add it. The host authenticates Console accounts, and it also receives OAuth token exchange, refresh, and revocation for claude.ai accounts, so both kinds of sign-in require it.